**Q: Our team doesn't use Luminance, Kira or anything like them. I assume the ai-tool-handoff skill in Anthropic's corporate-legal plugin just does nothing for us?**

Correct, provided your practice profile says so. The skill reads the "AI-assisted review" section of `~/.claude/plugins/config/claude-for-legal/corporate-legal/CLAUDE.md`. If that file says no AI tool is used, the skill is a no-op and everything goes directly through diligence-issue-extraction.

For teams that do use one, the same section supplies four things: the tool in use (Luminance, Kira or none), the clause types it is used for, the trust level (use as-is, spot-check or full re-review), and the handoff process, meaning who loads the documents and who quality-checks the output.